**`client.beta.sessions.list` (Anthropic Python SDK)**

`client.beta.sessions.list(**params)` lists Managed Agents sessions through GET `/v1/sessions` in the Anthropic Python SDK's beta namespace. Its return type is `SyncBidirectionalPageCursor[BetaManagedAgentsSession]`, which differs from the related beta list methods. Listing session events, session resources, session threads, environment work or deployments produces a `SyncPageCursor` of the matching item type.

```python
# client: Anthropic Python SDK client; params: request parameters
# SyncBidirectionalPageCursor[BetaManagedAgentsSession]
sessions = client.beta.sessions.list(**params)

# SyncPageCursor[BetaManagedAgentsDeployment]
deployments = client.beta.deployments.list(**params)
```